Eval results that miss your requirements even after you raise effort on a Claude Opus model are the signal to change models on the Claude API. Effort is the parameter that controls thinking depth. Until that point, the latest Claude Opus model is the recommended starting place for most workloads. Past it, the model intended for demanding reasoning and long-horizon agentic work is Claude Fable 5.2, requested with the ID `claude-fable-5-2`.